**Q: I'm an owner of our Claude Enterprise organization, and people keep telling me their synced plugins are blocked in Claude Desktop. What do I need to change to get them back?**

Turn on two settings together: "Plugins and skills" and "Cloud code execution and file creation". Anthropic's Claude changelog entry of December 7, 2026 says owners get plugins back in Claude Desktop by enabling the first along with the second. The block itself dates from November 30, 2026. Since then, Claude Enterprise organizations with "Plugins and skills" off have had synced plugins blocked in Cowork and the Code tab in Claude Desktop. You may know the "Plugins and skills" switch by its earlier name, "Skills".